Anything inside a Claude Managed Agents cloud sandbox can leave it under one networking setting, and that risk is the reason not to adopt the setting to silence an error. A developer whose code in a `limited` sandbox receives a restriction 400 or 403 from the Claude API may read, at the end of the message, a suggestion to use full or unrestricted network access. The correct response is to move the calls out of the sandbox. The setting to avoid for this purpose is `unrestricted` networking. Managed Agents is in beta.